**Q: We're building a small Go admin tool for our Claude API tunnels. It has to make a tunnel, look one up, and show the ones we have. Which methods cover that?**

Use the beta `client.Beta.Tunnels` service in the Anthropic Go SDK, which wraps the /v1/tunnels endpoints. `New` creates a tunnel through POST /v1/tunnels, `Get` fetches one through GET /v1/tunnels/{tunnel_id}, and `List` reads GET /v1/tunnels.

```go
var newParams anthropic.BetaTunnelNewParams
created, err := client.Beta.Tunnels.New(ctx, newParams)

var query anthropic.BetaTunnelGetParams
tunnel, err := client.Beta.Tunnels.Get(ctx, tunnelID, query)

var listParams anthropic.BetaTunnelListParams
page, err := client.Beta.Tunnels.List(ctx, listParams)
```

`New` and `Get` each return `*anthropic.BetaTunnel`, while `List` returns `*pagination.PageCursor[anthropic.BetaTunnel]`. Of the three, only `Get` takes the tunnel ID string.